`compliance_configuration_restricted` is an HTTP 403 error code returned by the beta Claude Tag API. It applies when the organization's compliance configuration does not let Claude Tag store anything new. The details object that comes with it is `BetaComplianceConfigurationRestrictedErrorDetails`, whose single field repeats the error code.

```
BetaComplianceConfigurationRestrictedErrorDetails
  error_code: "compliance_configuration_restricted"
```